**`type` and `key`**

`type` and `key` are keyboard members of the Claude API computer use toolset `computer_toolset_20260801`. `type` enters the literal string in `text` at the current keyboard focus. `key` reads `text` as a key or a `+`-joined combination, such as `"Return"`, `"ctrl+s"` or `"alt+Tab"`, and presses it `repeat` times. The optional `repeat` runs from 1 to 100 and defaults to 1.

```json
{
  "type": "tool_use",
  "id": "toolu_01Sb4g7TkY9wLu3pX6zM8eQc",
  "name": "key",
  "toolset_name": "computer",
  "input": { "text": "Tab", "repeat": 4 }
}
```